**Q: Will any KMS key we already own work as the new default for our bucket?**

I'm fairly new to this. We have an Amazon S3 bucket as customer-owned storage for Enterprise Frontier Safeguards (beta) on Claude Platform, we built the IAM roles ourselves, and I'd like to reuse a key that's already in the account.

**A:** Only if it qualifies. The replacement has to meet the same requirements that apply to a bucket's key in setups built with your own tooling, listed in the **Your own tooling** tab of Create your bucket and its KMS key, so compare your key against them first. When you set the bucket's default encryption, name the key by its key ARN. After that, register the bucket again and activate it.